**Commercial Counsel plugin with DocuSign connected**

The Commercial Counsel plugin (`commercial-legal`), published in Anthropic's claude-for-legal repository, does two things when DocuSign is connected: it tracks signature status, and it routes envelopes in approver order. DocuSign is one of the four connectors configured in the plugin's `.mcp.json` file, where its role is signature status and envelope tracking. The other three connectors are Ironclad, Slack and Google Drive.